**I'm writing a system prompt for a Claude Managed Agents analyst that should put several plotly charts in one HTML report. What should I tell it about embedding them?**

The Claude Cookbook data analyst agent spells out a three-part pattern in its system prompt. Each chart is built as a separate `go.Figure()`. Each figure is embedded with `fig.to_html(include_plotlyjs=False, full_html=False)`. The plotly library is loaded from the CDN a single time, in the page's `<head>`.

The wording in that prompt is:

```text
## Charts
- Build each chart as its own `go.Figure()`, embed with
`fig.to_html(include_plotlyjs=False, full_html=False)`, and load plotly
from the CDN once in <head>.
- Always set `marker_color` and `template='simple_white'`.
```

The same prompt asks for three or more embedded charts in a single `report.html`.